# How to launch Claude Code on Claude Platform on AWS for a team

These steps assume a workspace already provisioned through Claude Platform on AWS (the Anthropic-operated Claude API with AWS authentication and AWS Marketplace billing), plus working AWS credentials or a workspace API key.

**1. Route Claude Code to the provider.** Replace the example workspace ID with your own.

```bash
export CLAUDE_CODE_USE_ANTHROPIC_AWS=1
export ANTHROPIC_AWS_WORKSPACE_ID=wrkspc_01ABCDEFGHIJKLMN
export AWS_REGION=us-east-1
```

**2. Fix the model versions.** With explicit IDs in place, a new model release won't move the whole team together.

```bash
export ANTHROPIC_DEFAULT_OPUS_MODEL=claude-opus-4-8
export ANTHROPIC_DEFAULT_SONNET_MODEL=claude-sonnet-5
export ANTHROPIC_DEFAULT_HAIKU_MODEL=claude-haiku-4-5
export ANTHROPIC_DEFAULT_FABLE_MODEL=claude-fable-5
```

**3. Decide on cache lifetime.** Prompt caching is already on, with a 5-minute TTL (time to live). Add `ENABLE_PROMPT_CACHING_1H=1` if you want a 1-hour TTL and accept that 1-hour cache writes are billed at a higher rate.

**4. Start the CLI.** Run `claude`. When the provider is active, the startup banner displays `Claude Platform on AWS`.

**5. Check the details.** Enter `/status`. The `API provider` line should read `Claude Platform on AWS`, and you should see your `Workspace ID` and the `AWS region`. A `Claude Platform on AWS base URL` entry appears if you set an override.

**6. Correct the routing if needed.** Requests that still reach `api.anthropic.com` most likely mean that `CLAUDE_CODE_USE_ANTHROPIC_AWS` is missing or holds a value that doesn't parse as truthy. Set it to `1` and run `/status` again. Look also for `CLAUDE_CODE_USE_BEDROCK` and `CLAUDE_CODE_USE_FOUNDRY`, because either one outranks Claude Platform on AWS when set. Unset them if they are present.